**Q: I assumed a Claude Code subagent always knows everything I've discussed so far, and that its work piles up in my conversation. Is that right?**

Neither part holds in general. A subagent in Claude Code runs in a context window of its own, and an ordinary subagent starts fresh, without your conversation history. The exception is a fork: a forked subagent begins with a copy of the conversation up to that point.

Whichever kind it is, the tool calls that the subagent makes stay out of your main context. When the subagent is done, Claude receives a summary of the work. That separation is why subagents are one of the ways, besides compaction, to control what loads into your context window.